**`finish_reason: "length"` with `response_format` on the OpenAI SDK compatibility layer**

On a request that sets `response_format` through the Claude API's OpenAI SDK compatibility layer, `finish_reason: "length"` signals that the JSON can be cut short or missing. Discard that output and resend with a higher `max_tokens` or `max_completion_tokens`. If the retry ends with the same value, stop resending and check that the prompt and the schema ask for the same keys and values. On models later than Claude 5.5, `"length"` can also mean that the response doesn't match the schema.